Two lawyers compare notes over lunch. One works for a firm that sells AI products to enterprise customers, and the other for a retailer whose staff use off-the-shelf AI tools internally. They wonder whether one setup process could suit them both.

The cold-start-interview skill, in the ai-governance-legal plugin of Anthropic's claude-for-legal repository, is designed around this difference. Before anything else, the interview works out whether the company builds AI products or deploys off-the-shelf AI tools. The skill holds that AI governance postures vary enormously and that these two kinds of company have almost nothing in common. In its words, "builder obligations and deployer obligations are nearly opposite exercises." The first lawyer's firm matches the skill's picture of a builder, and the retailer matches its picture of a deployer.